**Q: I'm new to MCP. I want my form to ask the user to choose from a fixed list of options. What schemas can I use for that field?**

In the Model Context Protocol (MCP) schema, version 2026-07-28, a form-mode `elicitation/create` request asks the user for information through a form in the client. A field with a fixed set of choices uses one of four current enum schemas, and two questions decide which:

- One value, each option with a display title: `TitledSingleSelectEnumSchema`
- One value, no display titles: `UntitledSingleSelectEnumSchema`
- Several values, each option with a display title: `TitledMultiSelectEnumSchema`
- Several values, no display titles: `UntitledMultiSelectEnumSchema`

The schema also contains `LegacyTitledEnumSchema`, but it will be removed in a future version, and `TitledSingleSelectEnumSchema` is its replacement.